**Q: Our build scripts shell out to `ant` today. If we move to Claude Models on Google Cloud (Google managed), do they carry over?**

They don't. The `ant` CLI doesn't support Claude Models on Google Cloud (Google managed), so those steps need rewriting around one of the two methods that work with this offering.

The first is the Anthropic client SDK, for example `AnthropicVertex` in Python, installed with `pip install -U "anthropic[vertex]"`. It authenticates with Application Default Credentials.

The second is cURL, which keeps you in the shell. You can get a token from `gcloud auth print-access-token` after running `gcloud auth login` or `gcloud init`. Send the request to the Agent Platform endpoint URL, leave `model` out of the body, and pass `anthropic_version` as a body field.